Selin, an on-call engineer, is paged because a Zoom meeting bot stopped trying to get in. She needs to know when it keeps going, how long it pauses, and when it quits. The function `joinMeetingWithRetry` in the Meeting SDK Bot (Linux) guide of the partner-built Zoom plugin, in anthropics/knowledge-work-plugins, defines this behavior.

It loops up to `join_retry_attempts` times:

```cpp
for (int attempt = 1; attempt <= config.join_retry_attempts; attempt++) {
```

If attempts remain, it pauses and tries again after a retriable error from `Join()`, or when the owner, the user whose OBF ("on behalf of") token the bot uses, is not present. The pause is constant rather than growing:

```cpp
this_thread::sleep_for(
    chrono::milliseconds(config.join_retry_interval_ms)
);
```

The function returns true once the join is confirmed. It returns false on a non-retriable error or when attempts run out, so Selin checks the logs for which of those two occurred.